`users.update` changes an organization member's role through the Claude Admin API, and `users.remove` takes a member out of the organization. Both live under `client.organization` in the Python SDK and accept the user ID as their positional argument, with `update` also taking `role`. A Claude Console organization runs them with an access token in `ANTHROPIC_AUTH_TOKEN` and with `ANTHROPIC_API_KEY` unset, since the SDK sends the key when both variables are set.

```python
client = anthropic.Anthropic()

user = client.organization.users.update(
    "user_01WxYzAbCdEfGhJkMnPqRsTu", role="developer"
)
removed_user = client.organization.users.remove("user_01WxYzAbCdEfGhJkMnPqRsTu")
```